A team has chosen the Claude model it wants to adopt and now needs the instructions for getting there. Migration guides on Claude Platform are written per model, and the right one is the guide for the target model. To see which guides exist and pick that one, the team starts from the index at `https://platform.claude.com/docs/en/about-claude/models/migration-guide.md`, titled Migration Guide.